SEP-1686, the Model Context Protocol (MCP) proposal for tasks created on 2025-10-20, singled out one kind of server for which its concerns were particularly relevant: MCP servers that abstract existing workflow-based APIs. It gave AWS Step Functions, Workflows for Google Cloud and APIs representing CI/CD pipelines as examples, among other applications. A task lets a client query the state and results of such work through a task ID.